Podcast transcripts are long, so a show-notes generator on Claude Opus 5.6 tags the final block of each request for caching. Once the final block became a one-reply hint, the Messages API began returning "cache_control is not permitted on a turn-scoped system message".

The hint is a turn-scoped system message (`clear_at: "next_user_message"`, beta header `mid-conversation-system-clear-at-2026-08-21`), which is cleared when a later user message appears. Cleared messages never enter a cache key, so a breakpoint there could not match anything. Move the breakpoint to the last block of the user turn before the hint:

```json
[
  {
    "role": "user",
    "content": [
      { "type": "text", "text": "Transcript: ...", "cache_control": { "type": "ephemeral" } }
    ]
  },
  {
    "role": "system",
    "clear_at": "next_user_message",
    "content": "List guests before topics in this reply."
  }
]
```

With the top-level automatic caching field, no such adjustment is needed, because it passes over turn-scoped messages when choosing its breakpoint.